With Claude's Managed Agents, the agent loop belongs to the session, so the SDK does not drive it. What remains on the developer's side is executing their own tools whenever the session makes a custom tool call. The SDK component that takes on that remaining task is the session tool runner. It ships in the TypeScript, Go and Python SDKs, and its beta support spans all models on two platforms, Claude Platform on AWS and the Claude API.